How a Plugin in a Claude Enterprise organization gains new versions depends on where it comes from. If it is synchronized from a repository, the repository supplies its versions and it takes no uploads. Uploading files with the Claude Plugins API's Create Plugin Version endpoint works for just one group of Plugins, namely those in a marketplace of the `manual` kind.